**Where to find a thread's agent definition and the multiagent roster on Amazon Bedrock**

In Claude Managed Agents on Amazon Bedrock (beta), two questions about agents are answered in different places. How the agent was defined at the moment a particular thread was created is captured in a snapshot on the session thread object, under its `agent` field. The multiagent roster is left out of that snapshot, so a developer looking for it has to consult the session's `agent` instead of the thread's.